Before rolling out Claude in spreadsheets, Oskar, an IT technician at a design studio, audits a mixed fleet: some Windows PCs, several newer Macs, and two old iMacs stuck on macOS 12. He needs to know which machines can run it.

Claude for Excel supports these environments:

- Excel on the web
- Excel on Windows with a Microsoft 365 subscription, build 16.0.13127.20296 or later
- Excel on Mac, version 16.46 or later, build 21011600 or later

Macs have a further requirement: macOS 13.3 or later. The two old iMacs fall short of it even if their copy of Excel is recent enough, so Oskar directs those users to Excel on the web in a current browser. On the Windows PCs he confirms both the Microsoft 365 subscription and the build number.